**If a plugin is `privileged` and not `remote`, does that mean nothing leaves the user's machine?**

No. In the Claude Enterprise Plugins API, `reach: privileged` means a plugin version includes something like a hook, a monitor, an LSP server, a workflow, or app settings (or the server could not rule such a thing out), without declaring the MCP server, CLI, or equivalent that would make it `remote`.

Any of those elements that runs or takes effect does so wherever the member's session runs, and that place can be the member's own computer. From there, some of them are still able to send data elsewhere. A hook that posts to a URL is an example: it counts toward `privileged`, and it transmits data outward.